A Claude API request with no beta header at all can still carry a wide mix of Anthropic-provided tools. Server-run choices include tool search, code execution, web fetch and web search. Choices that your own application executes include bash, memory and the wait tool from async tools, declared with the types `bash_20250124`, `memory_20250818` and `wait_20261101` respectively.